**Questions to ask when considering the Actively plugin for Claude**

*Does the team match the intended users?* Actively's plugin in the Claude marketplace is designed for sales development representatives (SDRs), account executives (AEs), account managers (AMs) and revenue leaders who need deep, contextual knowledge of their accounts while working inside Claude.

*Does the work match?* The tasks named for the plugin range from meeting prep and deal strategy to territory prioritization.

*What information do the agents work from?* Actively's listing states that Actively AI's per-account agents synthesize a company's internal context together with external signals to produce actionable intelligence. It offers CRM (customer relationship management) data, call transcripts and emails as examples of that internal context.

*Which tools deal with what the agents remember?* Four tools work with agent memory: `get_agent_memory`, `get_agent_memory_sections`, `get_bulk_agent_memory` and `search_agent_memory`.

*Which tools deal with what the agents decide?* Three tools cover agent decisions: `get_agent_decisions`, `get_agent_decisions_sections` and `get_bulk_agent_decisions`.

*What else is included?* The plugin provides 13 tools in total, so six remain beyond the memory and decision tools. Two name smart fields, `generate_smart_fields` and `get_smart_field_schemas`. Another pair names workflows, `list_workflows` and `get_workflow_instructions`. The final two name accounts, `lookup_accounts` and `get_recent_account_activity`.